**How to confirm that a Claude feature works on your Google Cloud offering**

Before building on a Claude feature from a Google Cloud project, establish which offering you use and then look up the feature for it. The two candidates are Claude Models on Google Cloud (Anthropic managed), where Anthropic runs the Claude API, and Claude Models on Google Cloud (Google managed), where Google runs Claude models inside Google Cloud's Agent Platform.

1. **Read the client name in your code.** Every Anthropic SDK puts `GoogleCloud` in the name of the Anthropic managed client and `Vertex` in the name of the Google managed client. A Java project therefore shows `GoogleCloudBackend` or `VertexBackend`. Go uses lowercase, so search for `googlecloud.NewClient()` or `vertex.WithGoogleAuth()`.

2. **Without code at hand, recall where you found Claude in the Google Cloud console.** The option labeled **Anthropic managed** is the Anthropic managed offering. Claude models listed in Model Garden are the Google managed offering, which requires the Agent Platform API (`aiplatform.googleapis.com`) to be enabled on the project.

3. **For one feature, open that feature's page.** Find it from the Features overview in the Claude Platform documentation and read its **Availability** section, which names each offering that supports the feature. Check for the exact name of yours, since the two names differ only in the parenthetical.

4. **For a broad survey, open your offering's page.** The Anthropic managed page and the Google managed page each include their own section on feature support.

A Java team whose code contains `VertexBackend`, for example, would look for "Claude Models on Google Cloud (Google managed)" in the Availability section.